**A parallel track for MCP Members who want to moderate**

An established contributor with Member status in the Model Context Protocol (MCP) project can take on moderation with no additional waiting period and without giving up another role. The candidate needs good judgment, discretion and a working grasp of the Code of Conduct, and a single Core Maintainer or Lead Maintainer acts as both sponsor and approver. Nobody has to moderate in order to advance technically, though the work is credited toward every role on the ladder. This parallel track is called Community Moderator.